The `ANTHROPIC_AWS_BASE_URL` environment variable holds a base URL for the beta SDK client for Claude Platform on AWS. Combined with an API key, it removes the need for an AWS region. Otherwise the client, `AnthropicAWS` in Python, needs a region to sign requests with SigV4 (AWS Signature Version 4) and to build the base URL. No default region exists, so the client fails with an error if it needs one and can't find it.